After a rebrand meeting, a product manager wants the main button color changed in the brand files that Claude follows for her wireframes, and she'd rather not edit JSON. In Claude Desktop on third-party (3P), version 20.10192.0 or later, she can ask Claude to change a design system (that folder of brand files) that she added on her computer. The request works in a chat, in a task, or in a Code session that runs on the computer.

The edit lands in the copy that Claude Desktop keeps. Her original folder stays as it was. That has a consequence: if she later clicks **Update** in **Settings > Design systems** and chooses the same folder, its files replace what Claude changed, and the old button color returns.